A Claude Code mod, a small TypeScript function that changes how Claude Code works, can be written by the user or by Claude Code. Anthropic describes the second option as using Claude Code to mod Claude Code. When asked to create a mod, Claude can write the TypeScript, install the mod, and hot reload it in the user's session.